A roller rink's scrolling LED sign displays only capital letters. The rink's developer asks Claude for a birthday announcement and calls Python's uppercase method on the reply's content, which crashes because the value is not a string. He had sent a plain string, so he expected one back.

The Claude Messages API treats the two directions differently. In a request, `content` can be either a string or an array of blocks. A response always uses the array form.

A request message may look like this:

```json
{"role": "user", "content": "Hello, Claude"}
```

The response's field looks like this:

```json
"content": [{"type": "text", "text": "Hello!"}]
```

For the sign, the code goes through the array, picks the blocks whose `type` is `text`, and uppercases their `text` values. Checking the type matters, since the array can also hold `thinking` and `tool_use` blocks.